**Q: If I just ask how a TRES skill works, that shouldn't launch the feedback flow, correct?**

Correct. The description of `tres-request-skill-update`, the feedback skill in the TRES Finance plugin for Claude Code, says: "Do NOT trigger for general questions about how a skill works". It is written to trigger only when the user wants to submit feedback or the conversation is ending. Listed trigger phrases include "submit feedback", "report a bug", "request a feature", "something is broken", "the MCP is returning wrong data" and "I love this skill". So asking what `tres-tx-story` does is outside its scope, while saying that something is broken is inside it.